Automating internal safety audits at a large energy company is the subject of one of Anthropic's customer case studies. The work runs on Claude, accessed through Google Cloud, so the product is recorded as Claude Platform and the partner as Google. The customer is AES, which operates globally in energy and whose location the study gives as North America.